Showing that a stream is still alive is not a need peculiar to events, so that job may eventually move into the core Model Context Protocol (MCP). Moving the client's cursor, its resume position, forward while no events arrive is different, because it belongs to the Events extension alone. In the design accepted as SEP-3415 (created 2026-10-05), one periodic message in push mode performs both liveness and cursor advancement, and that message is the heartbeat.